**Q: Can I teach only one part of the AI Fluency Framework, say Discernment, or does that defeat the purpose?**

Concentrating on one competency is a recognized option. In Claude Academy's course on teaching AI Fluency it is called the focused approach: a deep dive into a single competency of the four (Delegation, Description, Discernment and Diligence). A unit devoted to Discernment would be an example. The benefit is greater depth, and the students who gain from it are the more experienced ones. If your class is made up of beginners who need structure and sequential skill building, the linear approach, which steps through all four competencies in order, works best for them.